**What happens if I ask the Code Modernization plugin for status before I've done anything at all?**

When nothing exists yet for the system you named, the `modernize-status` command of Anthropic's Code Modernization plugin has a fixed answer. It points you to the plugin's starting command:

```
/code-modernization:modernize $system --source <path to the code>
```

Here `$system` is the name of the system and `<path to the code>` is where the legacy code lives. That command asks what the person wants done with the code and then starts preflight, the stage that comes before assessment and mapping in the plugin's order.